Kwame, an analyst at a company that sells invoicing software to other businesses, has two figures on his screen. One shows how many customers are still around, and the other shows that a new signup page beat the old one in a split test. He cannot tell whether the first is healthy or whether the second is noise.

Questions like these are the subject of `evaluate-metrics`, a skill included in the SuperMe plugin in the Claude marketplace. According to the SuperMe listing, the skill is meant for when the user asks whether a number or test result is good or real. Casual wording is enough; the listing's examples are "is 40% retention good for B2B", "is this A/B result real" and "what retention should we aim for".

Kwame can select "Add to Claude" on the SuperMe listing, state his two figures and ask about each in that plain way.